**Errata for a team wiki page on Claude Managed Agents data handling**

These corrections concern Claude Managed Agents on the Claude API, a beta feature (beta header `managed-agents-2026-04-01`). A "self-hosted sandbox" means that a worker program on your infrastructure runs the agent's bash and file tools; a "cloud environment" means that Anthropic runs the sandbox.

1. *Wiki: "Self-hosting the sandbox keeps conversations in-house."* Conversation history and tool results go to the Anthropic-operated Managed Agents service under both environment types. The model gets the result of every tool call that way.

2. *Wiki: "Memory stays local on our worker."* The worker downloads memory stores to `/mnt/memory/` and syncs them, while in a cloud environment Anthropic mounts them at that path. Memory stores and skills reach Anthropic either way.

3. *Wiki: "A self-hosted sandbox shortens retention and widens compliance coverage."* It lets tools run on hosts you configure, log and audit under your organization's own controls. The compliance coverage of Managed Agents, and how long it keeps conversation history, are the same for both environment types.

4. *Wiki: "Managed Agents supports ZDR."* It is not eligible for zero data retention. The one exception is self-hosted Managed Agents under Legacy ZDR. Sessions are stateful resources, and a transcript remains until you delete it.

5. *Wiki: "Session history can never live on our servers."* It can with self-hosted Claude Managed Agents, a different offering in which you run the entire service and store agents, sessions and session history yourself. Your Anthropic account team handles access requests. Each model request still sends conversation history and tool results to Anthropic by default.